**Reading Google Cloud bucket details for External Storage**

For External Storage on Google Cloud, a Terraform configuration can read the number of the project holding the bucket (`project_number`), the Google Cloud region the bucket is in (`region`), and the name of the bucket with the `gs://` prefix left off (`bucket_name`). The Anthropic Terraform provider groups these three read-only strings under `provider_config.gcp` in the items of its `anthropic_beta_external_storages` data source.